A property-maintenance platform splits its Terraform into a root and three modules, one each for triage, scheduling and follow-up agents. The developer wonders whether declaring the Claude plugin once at the top is enough.

It isn't. Each module that uses the Anthropic Terraform provider (beta) repeats the `required_providers` entry. A module without it makes `terraform init` try `hashicorp/anthropic` and stop. The module's entry names the source and leaves out `version`:

```hcl
terraform {
  required_providers {
    anthropic = {
      source = "anthropics/anthropic"
    }
  }
}
```

The `version` constraint belongs in the root, whose entry has the same `source` line plus, for example, `version = "~> 0.3.0"`, replaced with the newest minor version on the Terraform Registry. With three modules that all use the provider, the project ends up with four entries and a single version constraint.